Two similar-looking strings come out of the login code for a comic-book collection tracker, and the developer cannot tell which to send to Claude up front and which to hold back.

Sign in with Claude (beta) uses PKCE, in which the app sends a code challenge first and presents the matching code verifier later. The Python version of a pushed authorization request, where the back end posts the values to `/v1/oauth/par`, builds them like this:

```python
import secrets
from authlib.oauth2.rfc7636 import create_s256_code_challenge

state = secrets.token_urlsafe(32)
nonce = secrets.token_urlsafe(32)
code_verifier = secrets.token_urlsafe(64)
code_challenge = create_s256_code_challenge(code_verifier)
```

The request carries `code_challenge` with `"code_challenge_method": "S256"`, plus `state` and `nonce`. The `code_verifier` is left out of that request. The back end stores it in the user's session and sends it with the authorization code in Step 3, the code exchange.